`anthropic.types` is the module from which the Anthropic Python SDK's shared types are imported. It holds the general error types `ErrorResponse`, `ErrorObject`, `ErrorType`, `ErrorDetails` and `APIErrorObject`. It also holds per-category types: `AuthenticationError`, `InvalidRequestError`, `BillingError`, `GatewayTimeoutError`, `NotFoundError`, `OverloadedError`, `PermissionError` and `RateLimitError`. Each category type has a matching `...ErrorObject` type, such as `RateLimitErrorObject`.

```python
from anthropic.types import (
    ErrorResponse,
    RateLimitError,
    RateLimitErrorObject,
)
```